Extending a Claude application with one more option can leave the existing work uncomplicated. If a material recommendation app evaluates each material in a separate request, then introducing another material type or further criteria does not make the current requests more complex. This better scalability is one of the benefits of a parallelization workflow, where specialized sub-tasks run simultaneously and feed a final aggregation step.